**Q: Besides patents themselves, what warning signs does the ip-legal fto-triage skill look for?**

Four, if they are available and the user allows it. The freedom-to-operate triage skill in Anthropic's claude-for-legal repository has Claude sweep for:

- competitor patent filings around the product area;
- known targeting of the technology class by NPEs (non-practicing entities), such as network-coding NPEs in the Eastern District of Texas, Delaware or the Western District of Texas;
- standards-essential declarations (IEEE, ETSI, 3GPP), if the product touches a relevant standard;
- reported litigation in the technology space (CourtListener / RECAP, Unified Patents, Lex Machina).

These supplementary signals do not substitute for a patent search. Each one is "a reason to look harder, not a patent hit," and the output marks it as a signal rather than as an identified patent.